Compose-outreach, the message-drafting skill of the Common Room plugin in Anthropic's knowledge-work-plugins repository, defines a point at which Claude should stop short of writing. When Common Room returns little on the target and web search also returns little, the instruction is "don't draft". Claude is told to do three things in place of a draft: show only what was found, say what is missing, and ask the user for prior-conversation context or a reason to reach out now.